**Design review: Sign in with Claude for a CLI tool and web app**

*Proposal under review:* A web app gets a Claude sign-in button using Sign in with Claude (beta). A companion CLI opens the browser for sign-in, then polls the team's back end until the result appears. The proposal also assumes that signed-in users will fund the tool's Claude calls.

**Blocking: polling for the result.** A desktop, mobile or CLI app that waits on a sign-in's outcome must not obtain that outcome from the back end, and polling is one such method. The risk is that another person could sign in as the user. The CLI's handoff needs a redesign.

**Blocking: the billing assumption.** Approval of a sign-in neither lets the app use Claude on the user's behalf nor lets it charge them. Having customers pay for Claude usage calls for Linked billing, which is its own feature.

**Approved: the web flow.** On every button click the app directs the user to Claude, trades the returned code for an ID token, and finds or creates the account. This matches Claude Platform OAuth, where Anthropic is the OpenID provider and each sign-in is an OpenID Connect (OIDC) authorization code flow with Proof Key for Code Exchange (PKCE).

**Suggestion: offline access.** The proposal wants to confirm later that a user's access hasn't ended. That check uses new ID tokens, which the app obtains by asking for offline access. Such a sign-in establishes a sign-in connection, so plan for either the user or the team ending it.